**`/status` and `/model` in Claude Code**

`/status` and `/model` are two commands you type inside a running Claude Code session. `/status` shows which model the session is on. `/model` changes the model.

```text
/status
/model
```

Checking with `/status` matters because a session can run on a model you didn't choose, for example when organization admins set an overriding default or Claude Code has switched to a fallback model.